The risk-assessment skill in Anthropic's Operations plugin, part of the GitHub repository anthropics/knowledge-work-plugins, defines six risk categories. In the order the skill lists them, they are Operational, Financial, Compliance, Strategic, Reputational and Security. Each category comes with three short examples of what falls under it, such as system outages for Operational and data breaches for Security.